**I've spent years in architecture arguments. Did Tribe AI's CTO really say the monolith versus microservices debate is over?**

Yes, as her own view. Pooja Brown, CTO of Tribe AI, said in Anthropic's case study: "Gone are the debates of monolith versus microservices. Those have become Claude's problem." The debate she meant is the choice between building software as one application or as many small services. Brown did not say people have nothing left to do. In her account, what remains is human judgment, human experience, and understanding the real problem you are trying to solve. She made the remark while explaining that Tribe wants to change a customer's entire development lifecycle.